**A member saved their own plugin and nothing changed**

Saving a new version of a personal plugin in claude.ai does not always switch what a Claude Enterprise member is served: the version may be kept in storage until its content scan is done. A Git synchronization into a member-owned plugin can end the same way. So can a claude.ai save on a pinned plugin, and either route on an unpinned organization-owned plugin. During that time the Plugins API shows `latest_version_id` and `served_version_id` with different values, and the stored version is said to wait.